An author can't change the review instructions for a GitHub pull request by editing `REVIEW.md` inside that same pull request. Claude's Code Review, available to Team and Enterprise organizations, never follows instructions from the changes under review. The copy of `REVIEW.md` that guides what gets flagged is the one on the base or default branch.